**The `&` message prefix in Claude Code**

The `&` character took on a special meaning at the start of a message in Claude Code 2.0.45, released on November 18, 2025. Beginning a message with `&` sent the request as a background task to Claude Code on the web. The position is part of the rule: the character had to open the message. For example:

```
& Update the failing unit tests
```